A build engineer notices an odd pattern while Claude Code tidies her project. `timeout 5 cp a.txt b.txt` runs silently, yet `timeout 5 touch a.txt` stops and asks for permission, though both files sit in the project folder.

This is how Claude Code's `acceptEdits` permission mode treats prefixes. For paths inside the working directory or `additionalDirectories`, the commands `mkdir`, `rm`, `rmdir`, `mv`, `cp`, and `sed` stay auto-approved when a safe environment variable (such as `LANG=C` or `NO_COLOR=1`) or a process wrapper (such as `timeout`, `nice`, or `nohup`) comes in front.

`touch` is the exception. It can prompt when it carries anything beyond plain file paths: an option, a glob, or a prefix like `timeout 5` or `LANG=C`. To avoid that prompt, she can have Claude write `touch a.txt` with only file paths.